**Q: Taking a service account out of a workspace with the Anthropic Go SDK: which ID goes in the string argument?**

The workspace ID, not the service account ID. `client.Organization.ServiceAccounts.Workspaces.Remove` takes a context, then `workspaceID`, then an `anthropic.OrganizationServiceAccountWorkspaceRemoveParams` value.

```go
// client is your SDK client; ctx is a context.Context.
var body anthropic.OrganizationServiceAccountWorkspaceRemoveParams // fill in before calling
resp, err := client.Organization.ServiceAccounts.Workspaces.Remove(ctx, workspaceID, body)
```

The method sends DELETE /v1/organizations/service_accounts/{service_account_id}/workspaces/{workspace_id} and returns `*anthropic.OrganizationServiceAccountWorkspaceRemoveResponse`. The sibling methods `List` and `Add` put the service account ID in that second position, so a call adapted from one of them needs its string argument swapped. `Remove` has only one positional string, even though its path names two IDs.